**`FATAL: MANAGED_AGENTS_MCP_TOKEN must be set`**

`FATAL: MANAGED_AGENTS_MCP_TOKEN must be set` is the message with which the HTTP mode of the Claude Managed Agents TypeScript MCP server (`managed-agents/mcp-server-typescript` in anthropics/claude-quickstarts) stops. It has two causes: the token is not in `.env`, or it is shorter than 32 characters. The HTTP mode is the Streamable HTTP transport that claude.ai reaches over the network. The following command loads `.env` from the quickstart's directory:

```bash
bun run http
```